During code review at a drone-mapping firm, someone questions how the sync for Claude Enterprise cloud sessions picks its starting point. It stores the highest timestamp among the records it received and resumes from there.

For the Compliance API remote session list polled with `order_by=updated_at`, that value is unsafe. `updated_at` can lag the real activity, by 1 hour or more in a long turn, and one session's time can be stored after another session's later time.

Track run start times instead. A run is complete once `next_page` comes back `null` and its transcripts have been fetched; the initial default-order listing counts as a run. Set `updated_at.gte` about 2 hours before the last completed run began. If that run started at 10:00 UTC on December 3, 2026, send:

```bash
--data-urlencode "order_by=updated_at" \
--data-urlencode "updated_at.gte=2026-12-03T08:00:00Z"
```

A run that failed midway doesn't move the starting point.